Code that parses a Claude Enterprise chat from the Compliance API has to handle `null` in three places on every message: `files`, `generated_files` and `artifacts`, the arrays listing its files and artifacts. The message text sits in `content`, an array of blocks shaped like `{"type": "text", "text": "..."}`. The speaker is given by `role`, either `user` or `assistant`, the time by `created_at`, and the identifier by an `id` such as `claude_chat_msg_01M8tFcHwbQ2kY6NpEjRZv4D`. These objects make up the `chat_messages` array from Get chat messages.